`claude.exe`, the agent helper that Claude Desktop on Windows uses to run Chat conversations, Cowork tasks and Code sessions, must be allowed in addition to the Claude Desktop package itself. This applies on Claude for Government devices that are subject to AppLocker executable rules, App Control for Business, or endpoint security software with path-based rules. The helper is signed by Anthropic, and administrators allow it by publisher.